**`acme-guard/tests/guard.test.ts`: the example policy mod test in Claude Code**

`acme-guard/tests/guard.test.ts` is a TypeScript test file for `acme-guard`, the example Claude Code policy mod, meaning a mod listed in `prependPlugins` that can refuse others before they load. It holds two tests. One checks that `acme-guard` stops a mod that starts a process, and the other checks that it allows a mod that doesn't. Both pass against the example policy mod as written for administrators. Run them in your shell from the `acme-guard` directory:

```bash
claude plugin test
```